**Self-test: Claude Opus 5.5 documents published by Anthropic**

Claude Opus 5.5 (`claude-opus-5-5`) is a legacy Claude model released on September 22, 2026. Answer each question before reading the response below it.

**1. You want to read how Claude Opus 5.5 was evaluated for safety. Which document do you open?**

Open the system card at https://www.anthropic.com/claude-opus-5-5-system-card. It reports the model's safety evaluations.

**2. True or false: the Claude Opus 5.5 system card contains safety evaluations and nothing else.**

False. The card has a second subject, the deployment decisions made for Claude Opus 5.5.

**3. A colleague says that the instructions behind Claude Opus 5.5 on claude.ai cannot be seen. Is that right?**

No. A system prompt is the set of instructions a model is given for a conversation, and the one Claude Opus 5.5 uses on claude.ai and in the Claude apps is published at https://platform.claude.com/docs/en/release-notes/system-prompts/claude-opus-5-5.

**4. Someone searches the platform.claude.com release notes for the system card and finds the system prompt. What happened?**

The two titles share a first word, but the documents are hosted separately. The release notes on platform.claude.com carry the system prompt, and the system card is on www.anthropic.com.

**5. Match each request to a site.**

- (a) "Show me the decisions about deploying Claude Opus 5.5."
- (b) "Show me what the Claude apps tell Claude Opus 5.5 to do."
- (c) "Show me the safety evaluations."

Requests (a) and (c) both lead to the system card on www.anthropic.com. Request (b) leads to the system prompt, which is filed under `release-notes/system-prompts/` on platform.claude.com.